**Automatic compaction in a long agent loop**

A data-pipeline debugging agent runs for hundreds of turns. Its developer wants the history compacted once it grows past a size limit, while still uploading only the new messages on each call.

That combines compaction at a token threshold with message threads, the Messages API beta enabled by the `thread` parameter and the header `message-threads-2026-08-12`. Exactly one form works: the `compact_20260112` edit with `pause_after_compaction` set to `true` and no `instructions`. Since `pause_after_compaction` defaults to `false`, it must be set explicitly. Omitting it, or supplying `instructions`, returns a 400 error, as any other form does.

Platform matters as well. The supported form is available on the Claude API, Claude Platform on AWS, and Claude in Microsoft Foundry. An agent that needs its own `instructions` has to send the full conversation without `thread`.